The International Rescue Committee's Claude-built dashboard is a lightweight HTML file that can be sent to a facility manager. Staff drag and drop the local facility's Excel file into it, and neither connectivity nor coding is required. What they load is aggregate facility data, not individual patient records. The loading happens locally, and the data is not sent externally or stored on Claude's servers.